**Recognizing a Claude Tag Bundle in JSON**

A JSON object with `"type": "bundle"`, alongside `id`, `display_name`, `description`, `instructions`, `created_at` and `updated_at`, has the shape of a Claude Tag Bundle as the Claude API's example shows it. The two time fields use strings such as `2019-12-27T18:11:19.117Z`. Such objects fill the `data` array in the example response of the beta List Bundles endpoint, `GET /v1/organizations/claude_tag/bundles`:

```json
{
  "data": [
    {
      "id": "id",
      "created_at": "2019-12-27T18:11:19.117Z",
      "description": "description",
      "display_name": "display_name",
      "instructions": "instructions",
      "type": "bundle",
      "updated_at": "2019-12-27T18:11:19.117Z"
    }
  ],
  "next_page": "next_page"
}
```